Onboarding at a real-estate listing site has been trial and error: each new hire pings colleagues until a first request to Claude finally goes through. The tech lead wants a checklist for the team wiki.

The site uses Claude Models on Google Cloud (Anthropic managed), which is the Claude API run by Anthropic and reached through a Google Cloud project. Calling it takes these things:

1. A Google Cloud project with an active subscription and an Anthropic organization that has finished setup.
2. The `roles/claude.user` IAM role, granted on the project to whichever identity makes the calls. This role includes sending messages and counting tokens.
3. Application Default Credentials for that same identity.
4. The project ID and the workspace ID, which starts with `wrkspc_`.
5. The gcloud CLI installed, for local development.